**Design note: recording the outcome of a Claude Tag Bundle detach**

An internal admin tool needs to remove Claude Tag Bundles from Slack and log what happened each time. It uses Detach Bundle, a beta organization endpoint of the Claude API that works for a Slack channel as well as a Slack workspace. The tool sends `DELETE` to `/v1/organizations/claude_tag/bundles/{bundle_id}/targets/{target_id}`.

**Success records.** The tool treats a `BetaClaudeTagDeletedBundleTarget` object as confirmation. It verifies that `type` equals `"bundle_target_deleted"` and then logs `bundle_target_id`, the string that gives the identifier the Bundle Target had. The object carries an `id` field too, but the tool ignores it: `id` is deprecated, `bundle_target_id` is the field to use in its place, and their values never differ, so nothing is lost.

**Failure records.** Logging only the HTTP status would blur four separate errors together. Detach Bundle reports `api_key_scope_missing`, `claude_tag_writes_not_enabled`, `compliance_configuration_restricted` and `organization_level_scoped_api_key_required`, and every one of them arrives with status 403. The code that tells them apart is the value of `error.details.error_code` in the response body, so the log stores that value next to the status.

**Fallback path.** Those four codes are not the full range of possible failures. The general HTTP errors of the Claude API apply to this method as they do to any other, so the tool keeps a default branch that records the status and body of any other error response.